# Troubleshooting: gateway token problems in the Claude Office add-ins

This entry applies to Claude for Excel, PowerPoint, Word, and Outlook connected through an LLM gateway. First establish how the token reached the add-in: entered by hand in the add-in UI, or delivered by a bootstrap endpoint that returns gateway configuration with a declared token expiry.

**Symptom: IT rotated the token, and the user had entered the old one manually.**
Manually entered tokens do not refresh. The user signs out, then signs in with the new token. Warn Outlook users beforehand, because signing out deletes their saved Claude for Outlook conversations. Moving to a bootstrap endpoint keeps the token current and avoids these sign-outs.

**Symptom: the gateway rejects a bootstrap-issued token as unauthorized before it should expire.**
The add-in responds by calling the bootstrap endpoint once. It retries the request if the token it gets back differs from the rejected one, so check whether your endpoint is still returning the same token.

**Symptom: the bootstrap endpoint was unavailable when the add-in tried to refresh.**
Recovery attempts are built in. The first retry comes about a minute later, and further retries follow at growing intervals that top out at 90 minutes, continuing until one succeeds. An active user does not depend on that schedule alone: until a call succeeds, the add-in also contacts the endpoint before each message sent, no more often than once every 30 seconds.